**Zoom RTMS: one connection per stream**

Zoom RTMS, which sends a meeting's media to an app over WebSocket connections, allows only 1 connection per stream. According to the troubleshooting guide in the Zoom Plugin for Claude, this limit interacts badly with webhook retries. If the app's webhook handler takes too long to respond, Zoom retries the webhook. That retry creates a second connection, and the second connection kicks out the first. The app then sees random disconnections and duplicate connections.